SEP-414, the Final Model Context Protocol (MCP) proposal created on 2025-04-25, carves out an exception to the DNS prefixing convention for keys in the `_meta` field. The OpenTelemetry trace context keys `traceparent`, `tracestate` and `baggage` are written under those plain names, without a DNS-style prefix such as `io.modelcontextprotocol.`. The stated reason for the exception is to remain compatible with existing implementations and with the OpenTelemetry semantic conventions. The proposal is kept as accepted, and the current MCP specification is the authority on requirements.